A documentary editor first paid for Claude two years ago, canceled between projects, and came back on a Max plan two months before the Fable 5.2 launch. He assumes he counts as a new subscriber for the launch offer.

He doesn't. Fable limit resets restore usage spent on Fable models, and on Max, Ultra, and eligible premium seats their number (one to three) depends on subscription length. That length is measured at launch, November 9, 2026, from the date of the first paid bill. Canceling, pausing, or switching plans doesn't restart the clock, so he falls in the more-than-12-months tier and gets three resets.

On Team plans and legacy seat-based Enterprise plans, the count starts from the organization's first paid bill. Every premium seat in an organization therefore gets the same number of resets, as long as the seat holder joined before the launch-day cutoff of 10:00 am PT.